**Q: What does a well-described tool actually look like for Claude on Amazon Bedrock? Example, please.**

A: A weather tool makes a good model. Its `toolSpec`, the structure that holds a tool's `name`, `description` and `inputSchema`, is filled in like this:

- **`name`:** `get_weather`.
- **`description`:** several sentences that explain what the tool does, when to use it and what data it returns, namely temperature, conditions and humidity.
- **`inputSchema`:** a required `location` string, with specific examples of valid location formats such as "London,UK".

The format examples are worth copying in your own tools. With a sample such as "London,UK" in the schema, the expected form of the `location` value is spelled out for Claude alongside the fact that it is required.